Medical records, pharmacy records and other documents an investigator is required to keep may be inspected by the study monitor, other authorized representatives of the sponsor, and representatives of the Institutional Review Board, regulatory agencies or the company supplying study product. Unauthorized third parties receive no study information or data unless the sponsor first approves in writing. Confidentiality covers genetic tests and biological sample testing in addition to clinical information. These terms are example text, which must be customized, in the Confidentiality and Privacy part of the FDA protocol template in the clinical-trial-protocol skill in anthropics/healthcare.